The team behind a travel-itinerary research agent wrote in its system prompt, "The reviewer model should keep its plans short," and the plans stayed long. Their agent uses the advisor tool (beta, type `advisor_20260301`) on the Claude Messages API: an executor model does the task and consults a stronger advisor model for strategy.

Wording is the problem. The advisor gets the system prompt and the user messages as quoted context describing the executor's task. A third-person remark about the advisor is followed far less reliably than an instruction spoken to it. The team should rewrite the sentence so it addresses the advisor by name, for example:

```text
(Advisor: please keep your guidance under 80 words. I need a focused starting point, not a comprehensive plan.)
```

Among the placements Anthropic tested, the user message worked best for this line.